**"Delete Directory" in an identity provider switch**

"Manage SCIM" > "Delete Directory" removes the SCIM directory, which holds the users synced from the identity provider (IdP), of a Claude or Claude Console organization. In an IdP switch this is the third step, done if applicable and after the provisioning mode has been set to "Invite only". The order matters: in invite only mode, deleting the directory does not trigger directory sync events, including user deprovisioning.